**A proposal with nothing to test**

Hana organizes community meetings and has drafted a change to how a process around the Model Context Protocol (MCP) runs. She has heard that proposals need passing tests before they are complete, and she cannot imagine what a test would check.

Her draft is a Process SEP (Specification Enhancement Proposal), and it is exempt from the conformance test requirement. That requirement asks for a scenario and a traceability file in the conformance repository before a SEP reaches `final`, and three kinds of SEP do not have to meet it:

- Process SEPs.
- Informational SEPs, which offer a design issue or guidance with no new feature.
- Standards Track SEPs with no observable protocol behavior, namely documentation clarifications, schema annotations that do not change validation, and implementation-hardening recommendations.

A Standards Track SEP that adds or alters observable protocol behavior still needs its conformance tests.